**`PreCompact` and `PostCompact`**

`PreCompact` and `PostCompact` are the Claude Agent SDK's hook events for conversation compaction, the step in which the conversation is summarized. `PreCompact` is available in Python and TypeScript and runs your callback on a compaction request, for example to archive the full transcript before summarizing. `PostCompact` is TypeScript-only and runs your callback when compaction completes, for example to log the generated summary.